**We sell software that customers deploy on whichever cloud they like. Is there a Claude model for which keep-tail compaction works no matter the host?**

There are six. Keep-tail compaction (beta `compact-2026-09-04`: older turns summarized, recent turns kept verbatim) is listed on every platform for these models:

- Claude Opus 5.5, Claude Opus 5 and Claude Opus 4.8
- Claude Sonnet 5.5 and Claude Sonnet 5
- Claude Haiku 5.5

"Every platform" means the Claude API, Amazon Bedrock, Amazon Bedrock (bedrock-runtime, through the InvokeModel API with the beta in the request body), Claude Platform on AWS, Claude Models on Google Cloud (Google managed), and Microsoft Foundry hosted on either Anthropic or Azure. Any other supported model is absent from at least one of those lists.